A violation-store line such as `deny network-outbound host:port (resolved to a loopback address)` in Anthropic Sandbox Runtime (srt) names a class of address, for example loopback, link-local or cloud metadata, and omits the address, which only the debug log carries. The client is refused as in any policy denial. Over SOCKS the message is "connection not allowed by ruleset". Over HTTP or CONNECT it is a `403` with `X-Proxy-Error: blocked-by-sandbox-runtime`, the reason in the body and, for CONNECT, in the status phrase too. These signs mean that no address of an allowed hostname survived the resolved-address check.